# Decision Guide: Adjusting an Investment Proposal to the Prospect

The `investment-proposal` skill belongs to the meeting-prep-agent plugin in Anthropic's GitHub repository anthropics/financial-services. It serves two occasions, pitching a new client and presenting a new investment strategy, and it produces a professional proposal covering the firm's approach, proposed allocation, expected outcomes and fees. Its instructions to Claude change with the prospect's circumstances.

**Who is the reader?** A retiree, a small business owner and a corporate executive each call for a matching tone.

**Is there a concentrated stock position?** If so, the proposal addresses it directly.

**Is the prospect weighing robo-advisors?** The emphasis then goes to planning and relationship value.

**Is the prospect price-sensitive?** The proposal leads with total value and outcomes, not just fees. Its one-page "Fee Structure" section shows the advisory fee schedule, tiered if applicable, the underlying fund expenses and an estimate of the total all-in cost. That section also compares the fees to industry averages and states the value proposition, which is what the client gets for the fee.

**Is the prospect leaving another advisor?** In that case "Getting Started" includes a transition plan. The skill gives a reason for its importance: clients fear the disruption of switching advisors. The rest of that section covers account opening, the timeline for transferring assets, expectations for the first 90 days, required documents and next steps.

**What holds in every case?** The proposal references the prospect's specific situation so that it feels personalized rather than templated. It sets realistic expectations and stresses process instead of overselling performance. It always carries disclaimers, such as that projections are hypothetical and one on past performance.